**Secrets in URLs that pass through the Agent Proxy**

A secret embedded in a URL path, nested in the value of some other parameter, or carried under an unlisted spelling of a parameter name will show up in Anthropic's request check unmasked. Claude Code's self-hosted Agent Proxy masks query values by the parameter names an administrator lists, and these locations fall outside that list. Such gaps are an example of why query redaction through `SELF_HOSTED_AGENT_PROXY_REDACT_QUERY_KEYS` counts as best effort, and why it's advisable to avoid putting secrets in URLs wherever possible.